**How to turn your notes into a team doc in Claude**

These steps produce a doc artifact in Claude: a document that Claude creates from a chat and that your teammates can work on with you. Your plan determines what you can make and share.

1. **Add connectors if you want Claude to fill gaps.** With connectors such as Slack and Google Drive added, Claude can fill in the gaps when it builds the doc from your notes.

2. **Describe the doc in the chat.** Give Claude your notes and say what the doc should contain. For example:

   > Here are my notes for next week. Add them to a doc my team can edit. Include what's due, who owns what, and flag anything that carried over from last week.

3. **Look over the result.** Claude creates the doc right next to your conversation, so you can read it beside the chat and decide whether it is ready to share.

4. **Add teammates.** Once the doc is ready, add people from your organization.

5. **Set access for each person.** You choose how much access every teammate gets. The levels range from viewing and commenting to updating and editing the doc, so a manager who only needs to read the plan can have less access than a teammate who will rewrite parts of it.

6. **Work together.** Everyone you added can see who else is active in the doc. They also see the comments and changes that others make.